A maintenance planner tells Claude during Claude for Manufacturing setup that his team logs work orders in Limble, adds that he wants "just the systems part," and expects connection instructions to follow.

Limble is not one of the plugin's four supported connectors, so in Step 1 the `onboarding` skill tells Claude only to say that the system will run on exports for now and to record its name for Step 12. Its model wording is: "No supported connector for SolidWorks. I'll run it on exports for now and look at connector options at the end." Claude does not search, give setup steps or mention `custom-connector` at that point.

Asking for just the systems part does not pull Step 12 forward. Connector options come after the gaps list, or when the planner asks for them by name, as in "what are our connector options."